`last_id` is the cursor that marks the end of the current result set in a response from the Claude Compliance API's `GET /v1/compliance/apps/chats`. Sending its value as the `after_id` query parameter on the next request retrieves the following page. Like `first_id`, it is an opaque string: clients should pass it back unchanged and never parse or interpret it, since the format may change without notice.